Renée leads design operations at a travel company and is reviewing a plugin before her team adopts it. She wants to know which actions it exposes for starting work, producing designs and changing them later.

The Subframe plugin's listing in the Claude marketplace names its tools. Three carry the design prefix: `design_page`, `design_component` and `design_snippet`. For creation, the list includes `create_project`, `create_page` and `create_component`. Editing is covered by `edit_page` and `edit_component`, and there is also a tool called `duplicate`. Pages and components therefore each have a design, a create and an edit tool. Renée can note these nine names in her review as Subframe's tools for designing, creating and editing UI, separate from the ones that handle fonts, icons, images and deletion.